A tech lead has two rules for `@Claude` in Slack. The first says to run the linter before committing to the billing repository. The second says that status updates in the release channel should be three lines or fewer. She has been putting both in whichever place is handy.

Claude Tag, Anthropic's hosted Slack app, has a separate home for each. Repository conventions belong in `CLAUDE.md`, which loads into the session after Claude clones the repository, so the linter rule goes in the billing repository's `CLAUDE.md`. Channel conventions belong in channel memory, the instructions Claude keeps for one channel and reads in every session there. She adds the update rule by telling Claude to remember it:

```text
@Claude remember for this channel: status updates are three lines or fewer
```